The build breaks on a shipping-rate tool's integration assistant. Its Go developer retrieves a passage about API keys from the company's guides and wants Claude to answer from it. He uses a Claude API `search_result` block, the content type for passing in one's own retrieved text, and assigns the passage string directly to `Content`. The compiler reports a type mismatch.

`Source` and `Title` on `anthropic.SearchResultBlockParam` accept strings, but `Content` differs. In the Anthropic Go SDK, it is a slice of text blocks, `[]anthropic.TextBlockParam`, and the passage goes in the `Text` field of an element:

```go
anthropic.ContentBlockParamUnion{OfSearchResult: &anthropic.SearchResultBlockParam{
    Source:    "https://docs.example.com/auth",
    Title:     "Authentication",
    Content:   []anthropic.TextBlockParam{{Text: "Send the API key in the Authorization header."}},
    Citations: anthropic.CitationsConfigParam{Enabled: anthropic.Bool(true)},
}}
```

A single passage is still wrapped in the slice. The double braces are the slice literal and its one element.